A recruiter checks her automated morning summary from Claude and finds that the part drawn from one of her connected tools is missing. On another day, the run seemed to be sitting still, waiting for her. Some weeks earlier, she had told Claude to check with her before using that tool.

That earlier choice can explain both symptoms. In Claude Cowork, a connector tool can be set to "Always ask," which has Claude ask before using it. A scheduled task that uses such a tool may wait for her answer, or it may finish without the tool.

Before relying on the summary, she should look at which connector tools the task uses and whether any are set to "Always ask." She can review past runs by clicking "Scheduled" in the left sidebar.